**Q: What do specific triggers look like in an Agent Skill description? Real examples, please.**

Here are two, each a `description` line from `SKILL.md` frontmatter, the text Claude uses to select a Skill. An Excel analysis Skill:

```yaml
description: Analyze Excel spreadsheets, create pivot tables, generate charts. Use when analyzing Excel files, spreadsheets, tabular data, or .xlsx files.
```

A Git commit helper Skill:

```yaml
description: Generate descriptive commit messages by analyzing git diffs. Use when the user asks for help writing commit messages or reviewing staged changes.
```

They use different kinds of trigger. The Excel one names the kinds of data involved, down to the .xlsx extension. The Git one names user requests: help with commit messages, or review of staged changes.